**Comparison: Claude Code in VS Code and in the terminal, mid-October 2026**

Versions 2.1.301 (October 15, 2026) and 2.1.302 (October 16, 2026) of Claude Code brought VS Code closer to the terminal on one point and added surface-specific features on others.

**Where VS Code came to match the terminal.** From 2.1.302, VS Code and the desktop app always send the main conversation's subagents to the background, as the terminal does, and no longer leave the choice to Claude. A subagent's own Agent calls went the other way: in VS Code, the desktop app, `claude -p` and the Agent SDK they default to the foreground.

**Where VS Code gained something of its own.** Version 2.1.301 added LaTeX rendering to Claude's responses in VS Code. Block math uses `$$` or multi-line `\[ … \]`, and inline math uses `$…$` or `\(…\)`. That release also added a "Get more usage" link to the usage-limit banner, which Pro and Max plans see in both the VS Code and JetBrains panels.

**Where the limits differ.** A mod, an extension with its own hooks and drawn interface elements, can draw a tree above the question dialog. Since 2.1.301 the allowances are:

| Surface | Content | Rows |
|---|---|---|
| VS Code, desktop app, mobile apps | Markdown allowed | Up to 48 |
| Terminal | Plain | 12 |